**`validate-store` commands by deployment type**

`cma-server validate-store` tests the secret manager of a self-hosted Claude Managed Agents server, and it has to run where the server runs, with the server's environment. On a host:

```bash
./cma-server validate-store -config /etc/cma-server/config.yaml
```

With Docker Compose, inside the server's container (on Arm, use `linux_arm64` in place of `linux_amd64`):

```bash
docker compose exec cma-server /opt/cma-server/bin/linux_amd64/cma-server validate-store -config /etc/cma-server/config.yaml
```

On Kubernetes, the same command runs as a Job under the server's service account.